**When an old $10,000 cap starts counting everything**

A Claude Enterprise org might have capped usage credits at $10,000 while on Standard and Premium seats. The figure survives the conversion to Claude Enterprise seats, but its scope widens to cover all consumption. Reaching it cuts off every user in the org, so raising it ahead of the migration is worth considering, particularly for a small cap. This setting, the hard ceiling on spending, is the org-level spend limit.